A company's SEC filing may arrive 1-5 days after its earnings release, and the form to retrieve depends on the quarter being covered: the most recent 10-Q for the first three quarters, the 10-K annual report for the fourth. Either one is found by searching the ticker symbol on SEC EDGAR (`sec.gov/edgar/searchedgar/companysearch.html`). That guidance is given to Claude in the workflow of the earnings-analysis skill, which Anthropic includes in the earnings-reviewer plugin of its financial-services GitHub repository.